A cooking instructor who posts lessons online likes it when animated elements appear over a speaker. He has heard that one of the video connectors for Claude handles such graphics, and he asks a more technical friend which of its tools relate to them.

The friend opens the Claude marketplace page for AI Producer by OpusClip, whose description includes motion graphics among the things a user can direct in chat. Three of the connector's listed tools have "motion asset" in their names:

```
list_motion_assets
get_motion_asset
materialize_motion_asset
```

She notes that the three names use different verbs: list, get and materialize. Only `list_motion_assets` is plural, while `get_motion_asset` and `materialize_motion_asset` are singular. The marketplace page for AI Producer by OpusClip shows the names only, so it doesn't tell her what inputs each of the three tools takes.